**What arguments does `registerTool` take in MCP TypeScript SDK v2, and what should my handler give back?**

It takes three: the tool's name, a config object and an async handler. This example comes from the SDK v2 guide in the mcp-builder skill of Anthropic's anthropics/skills repository, where `server` is a `McpServer` and `z` is imported with `import * as z from "zod/v4"`:

```typescript
server.registerTool(
  "example_greet",
  {
    title: "Greet",
    description: "Greet someone by name",
    inputSchema: z.object({ name: z.string().describe("Who to greet") }),
    annotations: { readOnlyHint: true }
  },
  async ({ name }) => ({ content: [{ type: "text", text: `Hello, ${name}!` }] })
);
```

The config holds `title`, `description`, an `inputSchema` built with `z.object({...})`, and `annotations` such as `{ readOnlyHint: true }`. The handler returns an object with a `content` array, here containing one item of type `"text"`.